The `build-agent` skill of Anthropic's Small Business plugin, which turns a task done by hand into a reusable skill, runs in seven steps:

1. Watch the task happen, or hear it described.
2. Separate what varies from what stays fixed.
3. Find the approval gates, the points where the owner must say yes.
4. Write the skill.
5. Test it on a real case.
6. Register it and set the cadence.
7. Share it, with approval.